Restricting a federation rule to a particular token subject relies on the verified JWT's `sub` claim. A value like the placeholder `repo:my-org/my-repo:ref:refs/heads/main` has no trailing `*`, so the subject must equal it exactly. Ending the value with `*` switches to prefix matching, where the subject only needs to begin with the given text. The field holding this value is `subject_prefix`, found under `match` in the `anthropic_federation_rules` data source of the Anthropic Terraform provider.